Moving a PDF prompt from a single Claude Messages API call into a batch requires no new content format. The user message still lists the base64-encoded file first and the question second, and it sits within `params` of the Message Batches API entry. The question is a `text` block, and the PDF travels in a `document` block, as this Python `params` value shows with `pdf_data` as the encoded PDF.

```python
params = {
    "model": "claude-opus-5-6",
    "max_tokens": 1024,
    "messages": [
        {
            "role": "user",
            "content": [
                {
                    "type": "document",
                    "source": {
                        "type": "base64",
                        "media_type": "application/pdf",
                        "data": pdf_data,
                    },
                },
                {"type": "text", "text": "What are the key findings in this document?"},
            ],
        }
    ],
}
```